**Long-running work that outlasts your machine's uptime in Claude Code**

Some efforts stretch across days or weeks, contain many tasks, and need to continue after you shut your computer down. If you also prefer giving one description up front to sending out and following sessions individually, the matching Claude Code approach is a project. It is a single continuing conversation at claude.ai/code or in the desktop app, whose threads (parallel sessions) can run in the cloud. Pro, Max, Ultra, Team, and Enterprise plans have it as a public beta.